Before approving a new add-on for the company's Claude users, an IT administrator wants a full inventory of the tools it exposes. The legal department has asked for the LinkSquares plugin, which handles agreements, legal requests and contract search inside Claude.

Its Claude marketplace listing gives 14 tools:

```
create_agreement
download_agreement
get_full_document_text
legal_request_action
legal_request_comment
list_contract_templates
list_legal_requests
list_uploaded_files
render_file_upload_widget
search_documents_public
search_results_public
show_legal_request
start_contract_template
update_form_field
```

Reading the names, the administrator can sort them into groups: two name agreements, four name legal requests, two name contract templates, two name file uploads, two begin with `search_`, and the remaining two are `get_full_document_text` and `update_form_field`. That accounts for all 14, which he records in his approval notes.